The tools of a remote MCP server become usable in Claude conversations once the server has been connected as a Custom Connector. A remote MCP server is a Model Context Protocol server that runs on the internet rather than on the user's machine. Its tools let Claude automate tasks, access external data, or integrate with the user's existing workflows. Which tools Claude may use is controlled in the connector settings, where individual tools can be enabled or disabled.